Suppose an organization sends one Claude model both standard-speed traffic and fast mode traffic (`speed: "fast"`). The growth of those two streams is capped independently, even though the model is the same. Growth in input tokens is also counted apart from growth in output tokens, and any model can be subject to such a cap. The Claude API calls these caps on the growth of token usage ramp limits.